Bubble describes itself as a fully visual app builder that requires no code. In its Claude marketplace listing, it says that everything Claude builds through the Bubble MCP (beta) stays visible and editable in the Bubble editor. There, users can read the app's logic as plain-language steps, fix what is off themselves, and continue changing the app long after the chat with Claude has ended.